Claude for Word, the Microsoft Word add-in for Pro, Max, Team, and Enterprise plans, accepts follow-up feedback on a draft. An example from finance memo drafting is "Too generic on point two. Use the customer count from the deck." The prompt identifies the weak point, says what is wrong with it, and names the specific data to use. If the revision arrives as a tracked change, review it before accepting it.